A shell script and an SDK-based service can both talk to the Claude API, yet only the script has to spell out a version date. Anthropic's client SDK supplies the version on the caller's behalf, while a direct HTTP request is responsible for sending it. The date travels in a mandatory request header named `anthropic-version`, and the script would send it like this:

```
anthropic-version: 2026-10-21
```